**Reacting to a failed build while nobody is at the keyboard**

Priya maintains a payments library. Her test pipeline takes forty minutes, so she goes to lunch, comes back, copies the failure log and pastes it into Claude Code by hand. She wants Claude to hear about the result as it happens.

Claude Code channels, a research preview feature, cover this. A channel is an MCP server that pushes events into a running Claude Code session. CI results, chat messages, alerts, webhooks and monitoring events can all be forwarded this way, so Claude can react while Priya is away from the terminal.

One limit shapes her setup: events only arrive while the session is open. If she closes Claude Code when she leaves, nothing reaches it. For an always-on arrangement, she runs Claude in a background process or a persistent terminal.